Atomic Agents is a plugin listed in the Claude marketplace at claude.com/marketplace/plugins/atomic-agents. It shares its name with the Atomic Agents framework, and its listing describes it as a "comprehensive development workflow for building AI agents" with that framework. The plugin's short summary on the marketplace page says that it includes specialized tools and best practice validation for this work.